Roles in Linked billing, the Claude Platform OAuth (beta) feature that lets customers pay for a product's Claude usage, depend on which organization is acting. In the developer's Claude organization, an Admin creates the OAuth app, the product's registration with Anthropic, in the Claude Console. In the customer's organization, the person who approves that app needs the Admin role or the Billing role. A user at the customer's company who holds neither role can't approve.